**I rebooted my laptop last night with a few Claude Code agents working. Are they still going, and where do I find them?**

They aren't running anymore. Claude Code background sessions, the ones you manage in agent view (the research-preview screen that lists your background sessions), run on your own machine, and shutting it down or restarting it stops them. Once the machine is back on, open a shell and run:

```bash
claude agents
```

That opens agent view, where the sessions appear again. Depending on what each one was doing and how long ago it last made progress, its row shows as `Needs input`, failed, or stopped.